Three jobs remain after a developer points a Claude API application at a newer model in hopes of a smaller bill. The code must be adjusted for whatever breaking changes the new model brings. The prompts, skills and tool descriptions need another audit. Effort has to be swept afresh, with the new model's own default as the starting point. These are the steps of any model migration, and a cost motive does not remove them.